Google Cloud's Agent Platform and Amazon Bedrock without the Mantle endpoint are the two provider setups that allow Claude Code's Code Mode when the cloud provider is reached with an Enterprise Admin Console sign-in. Bedrock with the Mantle endpoint does not meet the requirement under that sign-in. Code Mode, an experimental feature where Claude makes tool calls through JavaScript, additionally needs v2.1.331 or later of Claude Code on cloud providers.